No separate Node.js installation is needed to run a Node.js-based local MCP (Model Context Protocol) server that is packaged for Claude Desktop, because the app ships with its own Node.js environment. Servers written in Python and servers delivered as binaries can be packaged too. Node.js, Python and binary are the server types that Claude Desktop's desktop extensions support.